**Q: My Zoom MCP setup in Claude is failing and I don't know where to start. Is there a sensible order for checking things?**

The partner-built Zoom plugin (anthropics/knowledge-work-plugins, `zoom-mcp` skill) includes a four-step debugging checklist in its MCP error reference:

1. Confirm that the client can discover the current MCP tool list through `tools/list`.
2. Confirm that the bearer token is fresh.
3. Verify the exact MCP-specific scopes (the permissions on the token), not just adjacent REST scopes.
4. Re-discover the target meeting or recording instead of reusing guessed IDs.

The steps move from tool discovery to the token, then to its scopes, and finally to the identifier of the meeting or recording.